Priya writes a Python MCP server that receives invoices from Claude and signs its storage links with `boto3`. Testing with default client settings, she finds that the signature doesn't cover the length or write-once headers.

For Claude's file transfers, which use the experimental extension `io.modelcontextprotocol/files`, a signed upload URL should cover `Content-Length` and a write-once condition such as `If-None-Match: *`. In some regions, the default `boto3` signature covers neither header. The fix is to create the client with the bucket's region and this configuration:

```python
Config(signature_version="s3v4", s3={"addressing_style": "virtual"})
```

The bucket's name matters too. It should have no dot, because a dot puts the URL on a host that all customers share. Priya moves staging from `invoices.staging` to a bucket named `invoices-staging`. The extension is experimental, so breaking changes are expected.